**Tool runner (Claude SDK)**

The tool runner is an abstraction in the Claude SDKs, reached through the beta messages namespace, that performs the agentic loop on the developer's behalf. That loop is the cycle of calling the API, checking `stop_reason`, running tools, appending results and repeating. The developer has three jobs left: define each tool as a function, pass the list of tools to the runner, and retrieve the final message when the loop completes. In Python the entry point is `client.beta.messages.tool_runner()`.